Anthropic can turn off the link to a shared Claude Code session, for instance following an abuse or copyright review, and there's no way to restore it afterward. Two signs mark this situation. The session's visibility reads **Private**, and an attempt to share it once more fails with the message "Couldn't share this session. Try again."